**Q: Risotto plugin for Claude: which ticket operations does it expose?**

The Risotto plugin in the Claude marketplace provides six tools for tickets themselves and two for ticket comments. The ticket tools are list_tickets, get_ticket, create_ticket, update_ticket, resolve_ticket and escalate_ticket, which cover listing, fetching, creating, updating, resolving and escalating. For comments, list_ticket_comments lists the comments on a ticket and add_comment adds one. Together these eight tools line up with the listing's claim that users can browse tickets and resolve, escalate, and comment on requests without leaving their client.